**What creating an MCP tunnel leaves for you to do**

Creating an MCP tunnel in the Claude Console gives you a domain and a token. The feature, in research preview on Claude Platform, lets Claude reach MCP servers in a private network, but several jobs remain outside the act of creation.

*Running the software.* No traffic moves until the tunnel stack is up inside your network and has dialed in with the tunnel token. A Kubernetes cluster calls for the Helm deployment, and a single host calls for Docker Compose. Either one works with programmatic access, where the stack obtains the token and registers a CA certificate by itself, or with the manual flow, where you handle both.

*Establishing trust.* Inner TLS to your proxy is verified by Anthropic against the CA certificates registered on the tunnel. While none is active, the tunnel can't accept connections and the agent MCP server picker does not show it.

*Logging in to the server.* The tunnel transports requests and does not authenticate to the upstream MCP server. A server that demands OAuth or a bearer token still demands it. When you create a Claude Managed Agents session, click **Connect** on the server's card and save the credential in a vault.

*Opening the agent's network.* The environment chosen for the session may block MCP servers, and a warning under the **Environment** field tells you so. **Edit environment** opens a new browser tab. Under **Networking**, put the server's host, copied from the card's **Resolves to** line (for instance `wiki.abcd1234.tunnel.anthropic.com`), into **Allowed hosts**. The recommended setting for the **Allow MCP servers** checkbox is unchecked. Click **Save** and go back to the tab with the dialog box.